AgentsVerify is a plugin listed in the Claude marketplace on claude.com. According to its listing, it verifies email lists before outreach, meaning that addresses are checked ahead of sending. The listing gives two aims for this check: to reduce bounces and to keep more valid contacts. It also says the verification extends to catch-all domains.